The Claude bash tool keeps its session state on the client side. Claude does not run commands itself; it requests them, and the developer's application runs them in a bash session that the application owns. Maintaining that shell session between turns is the application's responsibility. With one bash process kept alive across tool calls, the working directory, environment variables and created files remain available to the next command.